**`egress.mode: fqdnGke`**

`egress.mode: fqdnGke` is a network egress setting of `cma-sandboxes`, the Helm chart that installs Claude Managed Agents self-hosted sandboxes on Kubernetes. In the chart's settings file it looks like this:

```yaml
egress:
  mode: fqdnGke
```

The mode has two known gaps. It does not filter DNS lookups, and it has no list of excluded internal ranges. On GKE, the chart's optional hostname egress mode also needs Dataplane V2.